Claude Sonnet 4 and Claude Opus 4 were marked as deprecated in the Anthropic Ruby SDK by version 1.34.0, released on 2026-04-14. Claude Opus 4.1 was not named in that change. Its deprecation marking came in a separate release, version 1.45.0 of the Ruby SDK, which was published on 2026-06-05.